**MCP Inspector load-test placeholders**

Placeholders are double-brace tokens that the MCP Inspector fills in for each call of a `--load` run. There are four:

| Placeholder | Becomes |
| - | - |
| `{{seq}}` | The call's number in start order, from `1` |
| `{{worker}}` | The index of the worker making the call, from `0` |
| `{{uuid}}` | A fresh random UUID (v4) |
| `{{rand:<min>-<max>}}` | A random integer from `min` to `max`, inclusive |

A `{{rand:…}}` whose bounds are reversed or out of range exits `1` with `load_args_invalid`, and this happens before anything connects.